`stopReason` is the camelCase property that holds the stop reason of a message in a batch result read with the Claude PHP SDK. The full path from a result entry is `$entry->result->message->stopReason`. It applies to succeeded results of the Message Batches API, so it is read after confirming that `$entry->result->type` is `'succeeded'` and not `'errored'`, `'canceled'` or `'expired'`.

```php
if ($entry->result->type === 'succeeded') {
    echo $entry->customID, ': ', $entry->result->message->stopReason, "\n";
}
```